**The `storage` field**

`storage` is the customer-owned storage control in Google-managed project data controls, a beta Claude API object for Claude on Google Cloud's Agent Platform. It describes your Cloud Storage bucket that is set for each region. Its type is `disabled` when the control is off and has no buckets, or `enabled` when it is on with a bucket for at least one region. The control covers the project's requests that name no user profile, and those that name a user profile with no bucket of its own for the project.